Red Team Access and Specialized Access, the two organization-only tiers of Anthropic's Cyber Verification Program (CVP), carry a tighter rule on membership than the program's general one. After approval, an admin may add people to the Claude Console workspace or Claude Enterprise custom role that holds the program, but only people on the team named in the application. Being on that team isn't sufficient alone: each person must meet the tier's security requirements, and the total must fit within the tier's limit.